**Q: I figured `content` in the Claude Messages API response would be a plain string with the answer, but printing it gives me brackets and braces. Did I break something?**

Nothing is broken. In a response from the Claude Messages API (`POST /v1/messages`), `content` is an array, and the generated reply sits inside it as blocks, which are JSON objects labeled with a `type`. Anthropic's example response holds one text block:

```json
"content": [
  {
    "citations": null,
    "text": "Hi! My name is Claude.",
    "type": "text"
  }
]
```

To get the words themselves, look in the array for the block whose `type` is `"text"` and read its `text` field. In this example that yields "Hi! My name is Claude." The block also carries a `citations` field, which is `null` in this response.